To tell one failure of a Python Agent SDK `query()` call from another, wrap the `async for` loop in `try` and add one `except` clause per error type. A missing Claude Code CLI corresponds to `CLINotFoundError`, an error result to `ResultError`, a failed process to `ProcessError`, and an unparseable response to `CLIJSONDecodeError`. The `claude_agent_sdk` package exports each class. Code that catches `ResultError` needs version 0.2.140 or later of the SDK.

```python
from claude_agent_sdk import (
    query,
    CLINotFoundError,
    ProcessError,
    ResultError,
    CLIJSONDecodeError,
)
```